# How to run your first agent team in Claude Code

Agent teams let one Claude Code session, the lead, coordinate other instances called teammates. They are experimental, disabled by default, and have known limitations around session resumption, task coordination and shutdown behavior.

**1. Enable the feature.** Set `CLAUDE_CODE_EXPERIMENTAL_AGENT_TEAMS=1` in your `settings.json` or environment.

**2. Choose work that involves no code writing.** Reviewing a PR, researching a library and investigating a bug all have clear boundaries. They let you see what parallel exploration offers without the coordination problems that parallel implementation brings. A review request can look like this:

```text
Spawn three teammates to review PR #142:
- One focused on security implications
- One checking performance impact
- One validating test coverage
Have them each review and report findings.
```

**3. Keep the team small.** Add teammates only if the work benefits from more of them running simultaneously. A focused group of three often does better than a scattered group of five.

**4. Find your teammates.** In in-process mode, they are listed in the agent panel below the prompt input. Move between them with the up and down arrow keys, and press Enter to view the one you selected.

**5. Stay involved.** Check on each teammate's progress, redirect any approach that isn't working, and synthesize findings as they arrive. Leaving a team unattended for too long raises the chance that effort is wasted.